**`agents.update()` and sessions that already exist**

`agents.update()` can change the type of an agent's `multiagent` block in Claude Managed Agents (beta), for instance from the older `coordinator` type to `multiagent_20261001`. The change replaces the block on the agent, but it does not reach sessions created earlier. Those keep the old `multiagent` block. A session begun under `coordinator` thus continues to delegate only to its listed agents and remains unable to start workflow runs, the background runs of many agents.